**Worked example: a team reviews its Claude API limits after June 26, 2026**

Consider an engineering team whose organization has a Claude API account and sends requests to Claude Opus, Claude Sonnet and Claude Haiku. The team learns that on June 26, 2026, Anthropic announced higher API rate limits (caps on API use over time) together with a simpler set of three usage tiers (the levels that set those caps). The team works through what this means for its account.

Its first question is whether it has a task to complete. It does not, because Anthropic stated that organizations didn't need to do anything for the change.

Next, the team asks whether the new arrangement could have left it worse off. According to Anthropic, no organization ended up with lower limits than it had before, and most organizations moved to a higher tier. The team can therefore expect limits at least as high as its earlier ones, but it cannot assume that its own tier rose, since that was said of most organizations rather than all.

To settle the point, an engineer opens the Claude Console, where an organization can check its tier and its current limits.

Finally, the engineer compares the three model families. Under the June 26, 2026 update, Claude Sonnet and Claude Haiku have the same rate limits as Claude Opus at every usage tier, so the limits should match whichever tier the organization is in.